**Switching to a new OAuth client ID**

*We're replacing the OAuth client that Claude Desktop uses for Google sign-in. I figure existing logins carry over, since it's the same people and the same Google accounts. Correct?*

They don't carry over. When you deploy a new value for `inferenceVertexOAuthClientId` to Claude Desktop on 3P with Google Cloud's Agent Platform (formerly Vertex AI), the app clears the refresh token that it stored from the earlier in-app Google sign-in. On the next launch, users see the **Sign in with Google Cloud** page and go through the Google consent flow in the browser again. Let people know before the change, and keep `inferenceVertexOAuthClientSecret` set alongside the client ID, because the sign-in page doesn't appear when only one of those two keys is set.